A "tidy up this chat" button is next on the list for a Python backend that helps landscapers quote jobs. On-demand compaction, in beta on the Claude API, gives the button its behavior: one request returns a summary of the conversation instead of a reply. In the Python SDK, the history is typed as a list of `BetaMessageParam`, and the call goes through `client.beta.messages.create` with the beta name and the `compaction` argument:

```python
import anthropic
from anthropic.types.beta import BetaMessageParam

client = anthropic.Anthropic()

history: list[BetaMessageParam] = [
    {"role": "user", "content": "Help me quote a small patio."},
    {"role": "assistant", "content": "Start with area, base material, and pavers."},
    {"role": "user", "content": "It is 20 square meters."},
]

response = client.beta.messages.create(
    model="claude-opus-5-6",
    max_tokens=16000,
    betas=["compact-2026-09-04"],
    messages=history,
    compaction={"type": "summarize"},
)
print(f"Stop reason: {response.stop_reason}")
```

A returned summary shows the stop reason `"compaction"`. The 16,000 limit covers the whole call, thinking included.